**Three questions to ask when testing a Claude skill**

Does the skill load when it should? Are its outputs correct? Does it do better than working without it? Each of these questions corresponds to one area of testing for Claude skills: triggering tests answer the first, functional tests the second and performance comparison the third. Anthropic lists these as the areas that effective testing typically covers, drawing on early experience, in its Complete Guide to Building Skills for Claude.